Whenever a crossword-construction agent asks for words matching a pattern, the puzzle app holds its reply until the agent has visibly come to a halt. The developer would like to drop that extra step.

Claude Managed Agents (beta) allows it. The halt is a `session.status_idle` event whose `stop_reason.type` is `requires_action`. The session emits it when a tool call is still unanswered and there is nothing else to do, and `stop_reason.event_ids` lists the calls waiting on you.

Waiting for that event is optional. The word search is a custom tool, run by the app itself, and the result of an allowed call can go out as a `user.custom_tool_result` as soon as `agent.custom_tool_use` arrives. One side effect is harmless: without async tools, the session still emits the `requires_action` idle event for that call, and the client can ignore it.